**`high`: the default effort on Claude Opus 5**

`high` is the default value of the effort parameter for Claude Opus 5, and it is the recommended starting point. Effort determines how much the model thinks. From `high`, adjust according to the results of your own evals, and step up to `xhigh` for demanding coding and agentic work. Effort defaults carried over from a prior model call for a fresh effort sweep, which means re-running your evals across effort levels.